**Mod buttons in the Claude Code VS Code extension**

The Claude Code VS Code extension gives mod buttons no hotkeys. A button that a mod draws there won't respond to the key set in its `hotkey`, which is one reason a mod's hotkeys can appear to do nothing. Activate the button by clicking it, or by pressing Enter on it once it has focus.